**Five mistaken assumptions about signing in with Claude**

Signing in with Claude is a beta feature that lets people use a Claude account to log in to a developer's connector, app or website. Teams new to it tend to get these points wrong.

**"Once registered, my app is open to everyone."** Registration puts the OAuth app in testing, a state that admits only its test users. Other Claude users can sign in after the developer publishes the app and Anthropic reviews it.

**"Each user must belong to a Claude organization."** A request limited to the account identifier, email address and name works for a person with no Claude organization. That changes if the app is limited to the developer's own organization.

**"An approved sign-in lets me charge Claude usage to the user."** Approval gives the app neither billing rights nor permission to use Claude on that person's behalf. A developer who wants customers to pay for the Claude usage in the product needs Linked billing, a feature separate from sign-in.

**"Everybody who adds my connector is offered Continue with Claude."** The dialog box carrying that option never appears for some people. Members of Claude Enterprise organizations are one example, and people on the Claude mobile apps are another.

**"My desktop app can ask my server when the login is done."** This design is unsafe. When a desktop, mobile or CLI app waits for the outcome of a sign-in, it must not obtain that outcome from the developer's back end, whether by polling or a similar method. Doing so could let someone else sign in as the user.